Routing, recorded actuals, geometry-derived hours, first principles: that is the sequence in which an operation's hours are sourced when Anthropic's Claude for Manufacturing plugin prices a job. If two sources are available for the same operation, their variance is reported. Setup time is never merged with run time, and capability flags plus a load check for each work center accompany the figures. The `quote-build` skill performs this per-operation ladder as step 10 of the `rfq-to-quote` chain.